A build engineer's company hosts several package types on one server. He wants Claude in Slack to stay away from the npm part only, while a colleague argues for cutting off the whole server.

Claude Tag supports both through a domain block, which stops requests a channel's sandbox sends through Agent Proxy. A new block covers all HTTP methods and all paths. To narrow it, the admin opens **Advanced** and enters regular expressions under **Path patterns (optional)**, for example:

```
^/api/npm/
```

With that pattern, only matching paths are blocked. The colleague has a point, though: blocking the whole host is more dependable than matching paths, so the **Path patterns (optional)** field should stay empty whenever possible. The engineer should use the pattern only if Claude still needs other paths on that server.